The vertical examples in the open-source Claude for commerce blueprint each pair a customer storefront with a merchant portal over fictional data. In the retail example, the storefront covers search, comparison, plans, cart, checkout, and memory over the built-in components. Its portal offers a daily digest, staged restocks and listing fixes, and the analysis delegate (a helper that runs read-only queries) over a SQL view.